# Deleting RBAC Groups Through the Claude API

An RBAC Group is an object that belongs to an organization, and the Claude API manages such groups through its RBAC Groups API. One operation in that API is Delete RBAC Group, which removes a group from the organization. The Claude API reference lists it in its beta section.

The operation uses the HTTP method `DELETE` on this path:

```
DELETE /v1/organizations/rbac_groups/{rbac_group_id}
```

Only one value goes into the path. `rbac_group_id` is a string, and it holds the ID of the group that the caller wants removed. An ID looks like `rbac_group_012rppKaSVsmTo6NqRDXQXNF`, so a request for that group targets `/v1/organizations/rbac_groups/rbac_group_012rppKaSVsmTo6NqRDXQXNF`. When the deletion succeeds, the API answers with a `BetaDeletedRBACGroup` object.

Two conditions limit who can use the operation and what it can remove.

The first concerns the organization. The whole RBAC Groups API, deletion included, is offered to Claude Enterprise organizations and to no others.

The second concerns where the group came from. Some groups are provisioned by an identity provider, and these have the source type `"scim"`. As long as a directory is connected, the API cannot delete a group of that kind. The restriction has two parts that apply together: the group's source type is `"scim"`, and a directory is currently connected.